**Q: What's a renderer mode in the commerce-builder scaffold, and how does a shopper actually finish paying?**

`/scaffold-commerce-agent` records a renderer mode for each surface, whether a UI, a text-only channel, a console, or headless. The mode is `components` when the surface renders `ui` events and `text` when the shell formats each payload as text.

For a shopping agent, the interview asks what completes the purchase after the `checkout` card: the app's own checkout route, the platform's hosted checkout URL, or, on a marketplace, one handoff per seller. The URL comes from `StorefrontBackend.checkout_handoff` or from the host at render time. The default is one UI in `components` mode, no existing cards, and the checkout handoff recorded as a TODO.